**Q: I assume the Enterprise Search plugin leaves rate limits and tracking what's connected entirely up to me?**

It doesn't. Anthropic's Enterprise Search plugin, part of the knowledge-work-plugins repository, includes a skill called Source Management that covers both. In this plugin a source is an MCP connection to one of your company's tools, such as chat, email or a wiki.

Source Management does four things. It knows which MCP sources are available, guides you to connect new ones, manages source priority, and handles rate limits. You still add new sources in your MCP settings. The skill works alongside the plugin's two other skills, Search Strategy and Knowledge Synthesis.